# Lab exercise: give Claude the tools of a local MCP server

**Goal.** Use the Anthropic TypeScript SDK to let Claude call tools from a Model Context Protocol (MCP) server that runs on your own machine.

**Why helpers.** The Claude API has an `mcp_servers` parameter that connects Claude directly to remote MCP servers. It suits servers that are reachable by URL when tools are all you need. A local server calls for the SDK's MCP helpers, as do prompts, resources, and tighter control over the connection. The four helpers, `mcpTools`, `mcpMessages`, `mcpResourceToContent` and `mcpResourceToFile`, come from `@anthropic-ai/sdk/helpers/beta/mcp` and translate MCP types into Claude API types, which saves boilerplate. This lab needs only the first.

**Step 1: connect.**

```typescript
import Anthropic from "@anthropic-ai/sdk";
import { mcpTools } from "@anthropic-ai/sdk/helpers/beta/mcp";
import { Client } from "@modelcontextprotocol/sdk/client/index.js";
import { StdioClientTransport } from "@modelcontextprotocol/sdk/client/stdio.js";

const anthropic = new Anthropic();
const transport = new StdioClientTransport({ command: "mcp-server", args: [] });
const mcpClient = new Client({ name: "my-client", version: "1.0.0" });
await mcpClient.connect(transport);
```

**Step 2: list, convert and run.** `toolRunner()` is the beta method that routes the model's inputs to the right tool and returns each result to the model.

```typescript
const { tools } = await mcpClient.listTools();
const finalMessage = await anthropic.beta.messages.toolRunner({
  model: "claude-opus-5-6",
  max_tokens: 1024,
  messages: [{ role: "user", content: "Use the available tools" }],
  tools: mcpTools(tools, mcpClient)
});
console.log(finalMessage.content);
```

`mcpTools` takes two arguments: the tool list and the connected client.

**Check your understanding.** One of the server's tools answers with a resource link, which the Claude API doesn't support. What happens? `toolRunner()` sends Claude a tool result marked `is_error: true` rather than throwing `UnsupportedMCPValueError`. An unsupported MIME type from a tool is handled the same way.